**My app answers questions about fairly recent events. How far back is Claude Opus 4.6 stuck, and would a newer Claude model help?**

Claude Opus 4.6 has a reliable knowledge cutoff of May 2025, the date through which its knowledge is most extensive and reliable. Its training data runs a little later, to August 2025, but May is the date to plan around. The current lineup reaches well beyond that. Claude Opus 5.6 and Claude Sonnet 5.6 have a reliable knowledge cutoff of October 2026, while Claude Fable 5.2 and Claude Haiku 5.5 have June 2026. If recency of built-in knowledge drives your choice, Claude Opus 5.6 and Claude Sonnet 5.6 have the latest cutoff among these five models.